When a Slack channel starts being shared with another organization, it turns into a Slack Connect channel, and an admin may want to know what happens to the Claude Tag access bundles already attached to it. According to Anthropic's changelog for the October 14, 2026 beta, those access bundles continue to apply to the channel after the change.